**What `stop_reason: "refusal"` tells you that status 200 can't**

`stop_reason` set to `"refusal"` identifies a request that a safety classifier declined on the Claude API. The HTTP status is 200 in that case, and it is also 200 when Claude declines in its own words, so the status code separates nothing. A check on the parsed JSON body, in Python:

```python
classifier_declined = response["stop_reason"] == "refusal"
```

The classifier's decline triggers fallback, the process of getting an answer from another model. A decline that Claude writes itself is ordinary text, and no fallback follows it.